Anneliese leads operations at a publishing house that uses Claude Desktop on a third-party (3P) deployment. After an update, she noticed that Claude, working in Auto in the Claude tab, made a change through a built-in connector without the approval card she used to click. She wants that card back for this one action.

The behavior dates from Claude Desktop v19.39161.1 (2026-12-17). That release changed Auto in the Claude tab so that its safety check, not an approval card, decided on most write tools of built-in connectors, meaning the tools that change something. The change also covered scheduled tasks. Microsoft 365 tools that send messages or change events were the exception and still asked.

For any other tool, the `toolPolicy` setting restores the card. Anneliese asks her administrator to set the tool in question to `ask` in `toolPolicy`, which keeps its approval card.